Keyword matching is how a city services chatbot currently decides which of its 250 tools to send: "pothole" selects the roads tools, "bin" selects waste collection. Residents phrase things in unexpected ways, the rules keep growing, and sending all 250 definitions would fill the context window with tools that a single question never needs.

The Claude API offers the tool search tool for this situation. It is a server-side tool that lets Claude discover tools dynamically from a large library, so the definitions do not all have to be loaded into the context window. It fits when an application has many tools but only a few are relevant to any given request, as with a resident reporting one broken streetlight.

The chatbot can retire its keyword rules and let Claude find what it needs. Discovered tool schemas are appended to the request rather than swapped in, which preserves the prompt cache.